Plain text, images, video, audio and files can each be sent with a tool of their own: `send_text_message`, `send_image`, `send_video`, `send_audio` and `send_file`. Locations, contact cards, templates, buttons and lists are covered by `send_location`, `send_contact_card`, `send_template`, `send_buttons` and `send_list`. All ten belong to the connector that lets Claude work with LetsBot, a WhatsApp Business management platform.